Five Google Cloud IAM permissions control agents on Claude Models on Google Cloud (Anthropic managed). `agents.create` authorizes `POST /v1/agents`, `agents.update` authorizes `POST /v1/agents/{agent_id}`, and `agents.archive` authorizes `POST /v1/agents/{agent_id}/archive`. The predefined roles `roles/claude.admin` and `roles/claude.user` hold these three. `agents.list` covers `GET /v1/agents`, and `agents.get` covers `GET /v1/agents/{agent_id}` together with `GET /v1/agents/{agent_id}/versions`. Both of those read permissions also belong to `roles/claude.viewer`.